A product trainer placed a Loom walkthrough on a slide, but in Claude Desktop on 3P (third-party mode) the slide shows a link where she expected a player.

A link is what a slide shows when `artifactsEmbeddedVideosEnabled` is off. This boolean key, "Allow embedded videos in artifacts", has been available since version 20.3155.0. It lets artifacts play videos from YouTube, Vimeo, Loom, and Google Drive, and each player loads straight from its site. It is on unless set to `false`, except in Claude for Government, where it is off unless set to `true`.

Her administrator first checks that value. Two other conditions apply where Claude runs on people's computers: `disableNonessentialServices` turns videos off too, and an organization under HIPAA gets none.